**Turning on resumption changes which recovery steps count**

A codebase might handle a certain stop according to the instructions of some other Claude Platform feature. After a request has resumption enabled, those instructions no longer govern that stop on that request, and a different set takes over. The replacement set is the recovery guidance for Resumable Messages, which is in beta. The deciding question is whether the request enables the feature.